**Vault scope and access**

Vaults in Claude Managed Agents (beta) are workspace-scoped credential stores. Anyone with a developer role or higher in the API workspace can create vaults, read them and attach them. A read returns metadata only, because secrets are write-only: a value can be stored but is not returned by a read.